**How do I take the spending ceiling off a Managed Agents session altogether, and how would I see that it worked?**

Update the session with `"budget": null`. With the Python SDK for Claude Managed Agents (beta):

```python
unbudgeted_session = client.beta.sessions.update(session.id, budget=None)
print(unbudgeted_session.budget)  # None
```

Any work that the budget had paused resumes, and the update produces a `session.updated` event whose `budget` is `null`.

Be sure before you run it, because removal is one-way. A session whose budget has been removed cannot be given a new one. If you want more room but still want a limit on the session, change the budget to a new `max_list_cost` (the cap, in cents) instead of removing it.